Skip Records from this Provider is an option in the HealthEx connector setup for Claude (Pro, Max, and Ultra plans, United States). It appears where the user reviews health systems in which records were automatically found and logs in to each portal one by one. Choose it when a login is unavailable or a set of records is unwanted. Each portal login asks for consent for the provider to give HealthEx access, which is expected. On EPIC sites, data sets are checked by default and can be unselected, and the user must select a duration of any length.